**`{"type": "any"}` and `{"type": "tool", ...}` side by side**

`{"type": "any"}` and `{"type": "tool", "name": "send_email"}` are the two `tool_choice` values that force a tool call in the Claude Messages API. The first requires a call and lets Claude select the tool. The second requires `send_email` and excludes every other tool.

```python
tool_choice={"type": "any"}
tool_choice={"type": "tool", "name": "send_email"}
```

Claude Fable 5.2 and 5.1, Claude Mythos 5.2 and 5.1, Claude Opus 5.6 and 5.5, and Claude Sonnet 5.6 and 5.5 answer both values with a 400 error. Other models accept them, though forcing returns an error with manual extended thinking (`thinking: {type: "enabled"}`).